The image, document, URL, or file error, which occurs when the Messages API can't accept such an input, behaves differently by thread type in Claude Managed Agents (beta) sessions with async tools. On the primary thread it is a stop, and after most stops the agent's scripts stay open. On a subagent's thread the `exhausted` error (a `session.error` event whose `retry_status` type is `exhausted`) isn't a stop: the server ends that thread's scripts and closes their calls by writing results with `is_error` set to `true`.